The team behind a podcast-transcript search app works on a mix of MacBooks and Linux desktops. Their admin wants to manage the Claude Console organization from a terminal and needs an install command that fits each machine.

The tool for this is the `ant` CLI, and signing in for a short-lived token with the `org:admin` scope requires its latest version. One curl command installs it on macOS, Linux, or Windows Subsystem for Linux (WSL):

```bash
curl -fsSL https://platform.claude.com/install/ant.sh | sh
```

Mac users who prefer Homebrew can install from Anthropic's tap:

```bash
brew install anthropics/tap/ant
```

The Homebrew method is for macOS, so the Linux desktops use the curl script. Running `ant --version` afterward shows the installed version, which can be compared with the newest release at github.com/anthropics/anthropic-cli/releases.